**Q: What listing material should be ready before I send an app to Zoom App Marketplace review?**

Six items on the pre-submission checklist in the Zoom plugin's Marketplace Publishing & ISV Guide concern the listing itself. The Zoom plugin is a partner-built plugin in Anthropic's knowledge-work-plugins GitHub repository. Before submitting, confirm that:

- All required scopes (the OAuth permissions the app requests) have descriptions.
- The privacy policy URL is valid and accessible.
- The terms of service URL is valid.
- A support email or URL is configured.
- The app description is clear and accurate.
- Screenshots show actual app functionality.

The same checklist also has three functional items, covering deauthorization cleanup, the OAuth flow and error handling.